**Per-project settings and state for a Claude Code plugin**

Hooks, commands and agents in a Claude Code plugin sometimes need settings that a user can change, or state that belongs to a single project. Anthropic's `plugin-settings` skill, part of the plugin-dev toolkit, says all three kinds of component can read such values from one file kept in the project root. That file follows the naming pattern `.claude/plugin-name.local.md`.